**The dashboard went quiet after a change**

Kenji, on call for site reliability, edited the place where his Anthropic organization sends monitoring data. His habit is to wait and refresh the dashboard until something appears, which leaves him guessing whether the new setup works.

That place is a telemetry destination, and the Anthropic Python SDK has a dedicated method for testing one: `client.organization.telemetry_destinations.test(destination_id)`. Its only argument is the destination's ID.

```python
# client is the Anthropic Python SDK client
result = client.organization.telemetry_destinations.test(destination_id)
print(result)
```

The method calls POST /v1/organizations/telemetry_destinations/{destination_id}/test. What comes back is a `TelemetryDestinationTestResponse`, a separate type from the `TelemetryDestination` object that `retrieve` and `update` return. Kenji adds the test call as the last step of his change script, directly after `client.organization.telemetry_destinations.update`.